**A way back during CA replacement**

"A way back" is a condition for replacing a certificate authority (CA) on Claude Code's self-hosted Agent Proxy, whether the serving CA or the interception CA. It requires you to keep the old files until a session works through the proxy. Once a session has done so, two cleanup steps follow: delete the old files, and remove the old CA from the runners.